For a museum's online tours, Lucía has built a Windows app that joins Zoom meetings and shares web pages. She would rather have a couple of words in a sentence be clickable than paste a bare address.

The partner-built Zoom plugin in Anthropic's knowledge-work-plugins repository shows how in its Windows Meeting SDK chat example. The address travels in an `InsertLinkAttrs` struct, whose `insertLinkUrl` field takes the URL as a wide string. The app then calls `SetInsertLink(linkAttrs, start, end)` on the message builder, an `IChatMsgInfoBuilder`, to attach the link to a range of the text. In the example, the words "this website" occupy positions 10-21, so the call passes 10 and 22, with the end value one past the last linked character.

```cpp
const wchar_t* content = L"Check out this website for more info";
builder->SetContent(content);

InsertLinkAttrs linkAttrs;
linkAttrs.insertLinkUrl = L"https://zoom.us";

builder->SetInsertLink(linkAttrs, 10, 22);
```